An operations manager at a hotel group wants an assistant to change one particular setting on one billing page of the company's Claude Enterprise organization, and nothing else around it. He searches the role editor for a page-by-page checkbox and finds none.

Admin permissions on Enterprise custom roles work per area, with three levels on the role's Permissions tab:

- **No access:** the member doesn't see the area in organization settings.
- **Can view:** read-only access.
- **Can manage:** full read and write access, which includes view access.

Within an area, a role receives all of View or all of Manage. Individual pages or settings can't be granted or restricted. The manager's real choice is between setting Billing to "Can manage," which opens the whole area to edits, and setting it to "Can view" while someone else makes the change.